**Q: I run Claude Code in `bypassPermissions` mode. Is there any way to stop it editing files outside my project, ideally covering everything it runs?**

For the file tools, yes. Set `permissions.blockWritesOutsideWorkingDirectories`, which requires Claude Code v2.1.314 or later:

```json
{
  "permissions": {
    "blockWritesOutsideWorkingDirectories": true
  }
}
```

`Write`, `Edit`, and `NotebookEdit` then refuse paths outside your working directories in all permission modes, `bypassPermissions` included. Some of Claude Code's own files, such as plan files, are excepted.

It doesn't cover everything, though. Shell commands, MCP tools, and the programs that hooks run are unaffected by this key. To restrict where shell commands can write, enable sandboxing.